# Worked example: a morning briefing with voice mode in the Claude mobile app

Priya is making breakfast and wants to hear what her day holds. Her hands are busy, so typing a prompt and reading the answer is impractical. Claude's voice mode, a beta feature on all plans, fits this situation: she can speak to Claude and listen to its spoken responses for the entire conversation.

**Starting.** She opens the Claude app on her phone (the steps are the same on iOS and Android). In the text input field, next to the microphone icon, is a sound wave symbol, which is the voice mode icon. She taps it, chooses a voice, and starts speaking.

**Listening mode.** Voice mode offers hands-free mode and push-to-talk mode. Priya leaves it on the default, hands-free, in which Claude listens continuously and replies at natural pauses in her speech. Her kitchen is quiet, the condition in which hands-free mode works best.

**Asking.** Priya has already connected Google Calendar, so she says, "What meetings do I have today?" Claude can use connected tools during a voice conversation, and Gmail, Google Docs, and Slack are other examples. Next she asks for recent news about a company she is meeting, and Claude can use web search for that.

**Adjusting.** She would like a different pace. While still chatting in voice mode, she taps the settings button in the bottom left corner, then taps her preferred pace. The voice can be changed in the same place.